A general manager asks on Monday whether the shop should chase a three-part request. Two parts look like a good fit, the third is doubtful, and the buyer has not answered any questions yet.

Step 5 of the `rfq-to-quote` skill in the Claude for Manufacturing plugin gives an answer immediately. It returns a provisional bid/no-bid with its reasoning and the specific unanswered questions that would change it, per line as well as overall. When lines deserve different answers, the RFQ (request for quote) is marked `partial`, and each line carries its own `line_recommendation`. At Gate 2 the estimator confirms or declines, per line where the lines differ.

Step 5 never waits for the customer. The skill explains that most RFQs arrive with at least one gap, so blocking on answers would stall the chain on nearly all of them.